**Comparison: `mcp-generate-instructions` and `mcp-usage` in Axe Accessibility**

The Claude marketplace on claude.com carries a plugin named Axe Accessibility, presented there as Deque's accessibility toolkit for coding agents. Its listing claims that the agent builds, tests and remediates accessibility in the loop, with the result that accessibility is never a separate, manual chore. Two of the plugin's skills, `mcp-generate-instructions` and `mcp-usage`, show two different ways of stating when a skill should be used.

| | `mcp-generate-instructions` | `mcp-usage` |
|---|---|---|
| Basis for use | Something the user asks for | The tools available and the subject of the task |
| What its description names | Requests such as "bake a11y into my coding agent", "generate accessibility instructions" and "add axe instructions to my repo" | Topics such as WCAG conformance, keyboard navigation, modal dialogs, accessibility and a11y |
| Stated tool condition | None among the requests quoted here | The Axe MCP Server tools `analyze` and `remediate` are available |

In the table, a11y is an abbreviation of accessibility, and the Axe MCP Server is the server included with the plugin.

Two cases illustrate the difference. A user who writes "add axe instructions to my repo" has made a request that `mcp-generate-instructions` is meant for. A user working on keyboard navigation while `analyze` and `remediate` are available meets both conditions for `mcp-usage`, whose description says it should be used whenever those conditions hold.